**Tool names for the trivago MCP server?**

Three tools are provided by the trivago MCP server, according to the Trivago listing in the Claude marketplace on claude.com:

- `trivago-accommodation-radius-search`
- `trivago-accommodation-search`
- `trivago-destination-price-trends`

Every name starts with the `trivago-` prefix. Two of them share the longer stem `trivago-accommodation-` and differ by the word `radius`, so they are easy to confuse when typed from memory. The third, `trivago-destination-price-trends`, is the only one whose name does not end in `search`. The server as a whole searches for hotels and other accommodations by travel dates and location.